On a self-hosted runner for Claude Code, one MCP server can load in reduced form even though `allowedMcpServers` never mentions it. With no matching entry, it comes up offering its repository tools and nothing else. This differs from the usual outcome, where a server that matches no allowlist entry is blocked outright. The server that behaves this way is named `claude-code-remote`, one of the servers that bypass the allowlist check.